**Keeping existing customers' links usable year after year**

For customers to keep paying for a product's Claude usage through their own Claude organizations, the product has to keep using the registration that those customers approved. A second OAuth app registered in the Claude Console can't use connections made with the first, because each connection is bound to the exact app that was linked. This is a rule of Linked billing (beta on the Claude API), and the practical consequence is to choose one production app and leave the feature on it the whole time it is offered.